Before an MCP app, an MCP server that serves interactive chat widgets, is submitted to the connector directory, it needs a pre-flight check. According to the `build-mcp-app` skill, static bearer authentication is for private deployments only and blocks listing. The checklist to run through ahead of submission is `references/directory-checklist.md`, found in that skill within the `mcp-server-dev` plugin.